A banked token profile is token usage already measured on an earlier eval cell, where a cell is a Claude model tier at one effort level. In a model × effort cost search, a low-effort candidate is projected from a low-effort cell's banked profile. Borrowing the profile of the incumbent (the current passing cell to beat) at a different effort overstates the candidate by roughly the effort ratio. One measured case read 2.8× too high, and the effort-matched projection reversed the verdict to cheaper than the incumbent.